**Q: I'm running the Claude Cookbook fraud-review notebook for MongoDB Atlas and I don't have an API key exported. I log in through the `ant` CLI. Will it refuse to start?**

No. In that Python notebook for Claude Managed Agents (published June 22, 2026), Anthropic authentication is a soft check. An API key (`ANTHROPIC_API_KEY`), an auth token (`ANTHROPIC_AUTH_TOKEN`) or a profile (`ANTHROPIC_PROFILE`, for example the `ant` CLI's workload-identity federation) all work. If none of the three variables is set, the notebook prints a warning and continues:

```
warning: no ANTHROPIC_API_KEY / ANTHROPIC_AUTH_TOKEN / ANTHROPIC_PROFILE found; relying on the SDK / `ant` CLI to resolve credentials.
```

It then creates `client = Anthropic()` and leaves credential resolution to the SDK or the `ant` CLI. You still need Anthropic API access by one of those routes, plus `MONGO_URI`, your Atlas SRV connection string.